**Q: New to all this, sorry! Most of my receipts are files saved on my laptop. How does the month-end close find them, and what if it can't get to my folders?**

That depends on the Desktop connector. In the receipts check of the month-end-prep skill (Anthropic's Small Business plugin), Claude first looks for attachments in your ledger. Then, if the Desktop connector is available, the skill has Claude scan your receipts folder for the month being closed. Claude asks you for the folder's path, and the default is `~/Documents/Receipts`.

Without the Desktop connector, the check still takes place. The skill tells Claude to ask you to confirm which expenses you have receipts for rather than silently skip the step.